**Briefing for studio leads: safeguards, defaults and overrides in Unreal Engine Skills**

*Subject.* Unreal Engine Skills is a Claude Code plugin that drives Unreal Editor through the Model Context Protocol (MCP). The points below follow its listing in the claude.com plugin marketplace.

*Reach.* The plugin uses Unreal's ToolsetRegistry to make hundreds of tools available, spread over 30+ toolsets. Gameplay Ability System, State Trees, widgets, Sequencer, Control Rigs, Niagara, materials, blueprints, actors and automation testing are among the areas named, and the list is not exhaustive.

*Safeguards.* Three safety rules are built in:

- Bulk changes are bracketed by saves, one before the change and one after it.
- Execution is serial, and the stated reason is to avoid game-thread deadlocks.
- Compilation wait guards are enforced.

*Default conventions.* A SessionStart hook auto-detects an Unreal project, including an engine source tree, and supplies context to Claude. That context is meant to make Unreal Engine conventions the default, with UObject patterns, Slate UI and UHT reflection given as examples.

*Overrides.* A studio with a custom workflow is not limited to the plugin's defaults. Unreal Engine Skills supports Agent Skills that are specific to a project, and these override the defaults. The result is two layers: the plugin supplies general Unreal Engine defaults, and project-specific Agent Skills take precedence over them for the studio's own workflows.